**Only the lead can spawn, and helpers get fewer turns**

Helpers cannot create further helpers in the Claude Cookbook's Messages API agent team "Multi-agent teams under latency pressure and budgets" (Python, September 18, 2026). Both roles can use the task tools, send messages and wait for messages, but spawning is reserved for the lead. A helper stops after at most 15 turns and reports to the lead, whereas the lead has up to 40 turns, the `run_agent` default. The helper call sets this up with these arguments:

```python
tools=[*TASK_TOOLS, SEND_MESSAGE, WAIT_FOR_MESSAGE],
report_to="lead",
max_turns=15,
```

The lead's list, `[*TASK_TOOLS, CREATE_SUBAGENTS, SEND_MESSAGE, WAIT_FOR_MESSAGE]`, differs by one entry: `CREATE_SUBAGENTS`.